**Plain DTO as a Claude schema in PHP: enough?**

*I already have data-transfer classes with typed public properties. I figured the Claude PHP SDK would take any of them as a structured outputs model. Wrong?*

A structured outputs model in the PHP SDK has two additions beyond typed properties. It implements the interface `Anthropic\Lib\Contracts\StructuredOutputModel`, and it uses the trait `Anthropic\Lib\Concerns\StructuredOutputModelTrait`. For a small class, both fit on one line:

```php
use Anthropic\Lib\Concerns\StructuredOutputModelTrait;
use Anthropic\Lib\Contracts\StructuredOutputModel;

class Address implements StructuredOutputModel { use StructuredOutputModelTrait; public string $street; }
```

Watch the namespaces: the interface lives under `Contracts` and the trait under `Concerns`. The SDK then maps native PHP 8 property types to JSON Schema, so `$street` becomes a `"string"`, and it is required because it isn't nullable. A property typed as another class that implements `StructuredOutputModel` becomes a nested object.